For a workspace whose two storage fields both name your own bucket, a scripted detach in Python sets each to `internal` and turns Anthropic Human Review on, since a detach that leaves review off may be refused by Anthropic. Omit `transcripts_storage` when it doesn't name the bucket. The Enterprise Frontier Safeguards (EFS) beta value is `efs-2026-10-01`, and the Admin API method is `client.beta.organization.workspaces.update`:

```python
client = anthropic.Anthropic()

workspace = client.beta.organization.workspaces.update(
    "wrkspc_01AbCdEfGhJkLmNpQrStUvWx",
    inference_data_privacy={
        "safeguards_storage": {"type": "internal"},
        "transcripts_storage": {"type": "internal"},
        "human_review": {"type": "enabled"},
    },
    betas=["efs-2026-10-01"],
)

privacy = workspace.inference_data_privacy
if privacy and privacy.safeguards_storage:
    print(f"safeguards_storage: {privacy.safeguards_storage.type}")
```